One morning an integration at Yusuf's agency stops authenticating to Claude for Government. He wants to know which key was cancelled, who cancelled it, and what it had been able to read. His own spreadsheet of keys is out of date.

The Compliance API's activities can answer much of this, through fields added in release 2026.11.10.2 of Claude for Government:

- On `api_key.created`, `scopes` says what the key can read.
- On `api_key.revoked`, the fields `api_key_id`, `name`, and `partial_key_hint` say which key it was.
- When Anthropic revokes a key, `reason` is `anthropic_revoke` and `detail` says why.

Yusuf looks for a recent `api_key.revoked` activity and uses those three fields to match it to his integration. If `reason` is `anthropic_revoke`, he reads `detail` for the explanation.